A mixed tool turn on the Claude API is one where Claude calls a server tool (run by Anthropic) and a client tool (run by the developer's code) in the same group of parallel calls. The API holds off on the server tool and returns at once so that the client tool can run first. The response has `stop_reason` `"tool_use"`, not `"pause_turn"`, and includes both call blocks with no server result:

```json
{
  "stop_reason": "tool_use",
  "content": [
    {
      "type": "server_tool_use",
      "id": "srvtoolu_01HxbWnMRmbWyMfUtJKC45rA",
      "name": "web_fetch",
      "input": { "url": "https://example.com/article" }
    },
    {
      "type": "tool_use",
      "id": "toolu_01PjgRJLbXrXEMZwDNYLnBqk",
      "name": "run_command",
      "input": { "command": "uname -a" }
    }
  ]
}
```